`.add_beta("<beta-name>")` and a beta field setter such as `.fallbacks(...)` do separate jobs in the Rust SDK for the Claude API (the `anthropic` crate, in beta). The setter fills in the field, while `add_beta()` supplies the beta header. The SDK never derives the header from the field, so a beta feature needs both calls on the params, here the `MessageCreateParams` from `anthropic::types::beta::messages`.

```rust
let params = params
    .add_beta("server-side-fallback-2026-07-01") // header
    .fallbacks(BetaFallbacksParam::Default);     // field
```